**Briefing: six Zoom Meeting SDK for Web errors, by number**

These entries summarize the Meeting SDK Web troubleshooting guide shipped with the Zoom plugin in Anthropic's knowledge-work-plugins GitHub repository.

**2, "Meeting not initialized."** `ZoomMtg.join()` ran before `ZoomMtg.init()` had finished. Move the join into the `success` callback:

```javascript
ZoomMtg.init({
  leaveUrl: '...',
  success: () => {
    ZoomMtg.join({ ... });
  }
});
```

**3001 or 3610, "Meeting does not exist."** A mistyped or wrong number is one cause; the SDK wants the 9-11 digit number, not the Meeting ID from the API. A deleted or expired meeting calls for a new one. A meeting that has not begun means waiting for the host or enabling "join before host".

**3004, "Wrong meeting password."** A password that looks correct may contain space or encoding problems, may have changed since it was obtained, or may still be URL-encoded. Read it from the invite link with `new URL(inviteLink).searchParams.get('pwd')`.

**3005, "Another meeting running."** The user already occupies a different SDK meeting instance. Call `ZoomMtg.leaveMeeting({})` and then join.

**3704, "API Key is invalid."** The SDK Key was refused because it contains a typo, comes from a different app type, or is not activated. Compare it with the key in Zoom Marketplace until the two match exactly.

**3710, "SDK Key is disabled."** A key that used to work now fails because its app was deactivated in Marketplace. Open Zoom Marketplace > Manage > Your Apps, then re-enable the app or create another.